**When I cancel a batch, do I just get an empty acknowledgment back, or is there something to parse?**

There is a full object to parse. The Claude API's beta Cancel a Message Batch endpoint returns a `BetaMessageBatch` object describing the batch. An example 200 response looks like this:

```json
{
  "id": "msgbatch_013Zva2CMHLNnXjNJJKqJ2EF",
  "archived_at": "2024-08-20T18:37:24.100435Z",
  "cancel_initiated_at": "2024-08-20T18:37:24.100435Z",
  "created_at": "2024-08-20T18:37:24.100435Z",
  "ended_at": "2024-08-20T18:37:24.100435Z",
  "expires_at": "2024-08-20T18:37:24.100435Z",
  "processing_status": "in_progress",
  "request_counts": {
    "canceled": 10,
    "errored": 30,
    "expired": 10,
    "processing": 100,
    "succeeded": 50
  },
  "results_url": "https://api.anthropic.com/v1/messages/batches/msgbatch_013Zva2CMHLNnXjNJJKqJ2EF/results",
  "type": "message_batch"
}
```

That is ten fields: the `id`, five timestamps (`archived_at`, `cancel_initiated_at`, `created_at`, `ended_at`, `expires_at`), `processing_status`, `request_counts`, `results_url`, and `type`, whose value is `"message_batch"`.